**Telling clients how long an answer stays fresh**

Mei runs a documentation server over the Model Context Protocol (MCP). Clients re-fetch her prompt list constantly, although it seldom changes, and a shared proxy in front of the server cannot tell what it may store.

The 2026-07-28 revision of the MCP specification introduced the `CacheableResult` interface (SEP-2549), which requires two fields on results of `server/discover`, `tools/list`, `prompts/list`, `resources/list`, `resources/read` and `resources/templates/list`:

- `ttlMs` is a freshness hint in milliseconds that lets clients cache responses and poll less.
- `cacheScope`, either `"public"` or `"private"`, controls whether shared intermediaries may cache the response.

For a list that is identical for everyone and good for five minutes, Mei includes these fields in the result:

```json
{ "ttlMs": 300000, "cacheScope": "public" }
```

Both fields complement the existing `listChanged` notifications, so she keeps sending those.